`x-mcp-header` is not limited to the top level of a tool schema. Model Context Protocol (MCP) proposal SEP-2243 (created 2026-02-04, Final) says this annotation, which designates a parameter for mirroring into an `Mcp-Param-{name}` HTTP header on Streamable HTTP, MAY be applied to properties at any nesting depth within the tool's `inputSchema`. The type rule still holds for the annotated property, which must be an integer, string or boolean. As a finalized SEP it is a historical record, and the current MCP specification takes precedence.